`JsonSchemaLocalValidation.NO`, from `com.anthropic.core`, turns off the Anthropic Java SDK's local schema check for a single tool. It is passed as a second argument to the class-based `addTool()` on the beta `MessageCreateParams` builder, which otherwise checks the JSON schema derived from the class. The Claude API then handles the check. `GetWeather` is the tool class here.

```java
import com.anthropic.core.JsonSchemaLocalValidation;
import com.anthropic.models.beta.messages.MessageCreateParams;
import com.anthropic.models.messages.Model;

MessageCreateParams.Builder createParamsBuilder = MessageCreateParams.builder()
    .model(Model.CLAUDE_OPUS_5_6)
    .maxTokens(2048)
    .addTool(GetWeather.class, JsonSchemaLocalValidation.NO)
    .addUserMessage("What's the temperature in New York?");
```